When revised constraints come as separate statements, a Claude Managed Agents application can put each one in its own text item and send them together in a single event. The lower bound is 1 item and the upper bound is 1000, so an empty array falls outside the accepted range.

```json
{
  "type": "system.message",
  "content": [
    {"type": "text", "text": "Use metric units."},
    {"type": "text", "text": "Address the user as Dr. Okafor."}
  ]
}
```

This array is the `content` field of the `system.message` event, which appends system context on supported primary models such as Claude Opus 4.8 and later.